**Three Orla Finance Ai Recipes skills compared by timing and material**

Orla Finance Ai Recipes is a plugin on the Claude marketplace made up of finance skills. Three of them differ in when they are used and in what they examine.

| Skill | When it applies | What it works through |
|---|---|---|
| orla-recipe-bank-eyes-check | Before the bank's reviewers ask | The business's own bank statement |
| orla-recipe-bank-request-reply | When a bank or payment provider has requested information | The request about business account activity |
| orla-recipe-bill-vs-contract | Before supplier bills are paid | The bills and what the contract agreed |

The two bank skills sit on either side of a bank's question. With orla-recipe-bank-eyes-check, the statement is read the way the bank's reviewers might read it. The skill lists the payments a bank may ask about and pairs each with the document that explains it, marking 'not found' otherwise. With orla-recipe-bank-request-reply, the question already exists and the skill answers it. Topics include a new beneficiary, the purpose of a payment, the source of funds and supporting documents.

The third skill concerns suppliers. Among the checks made by orla-recipe-bill-vs-contract are extra charges, the arithmetic of lines and tax, and unit prices set against the contract prices and any price review clause.

One limit is common to all three. According to the plugin's marketplace listing, no skill moves money or sends anything without the user's yes. On the listing's terms, no skill sends a reply to a bank or pays a checked bill unless the user agrees.